**Five guesses that fail in the Claude API PHP SDK**

Developers who write PHP against the Claude API from memory tend to reach for names and behaviors that the SDK doesn't have. These five come up early.

*Guess 1: `new Client(timeout: 5.0, maxRetries: 2)`.* The constructor of `Anthropic\Client` accepts neither argument. Both settings are keys inside `requestOptions:`, and `maxRetries` is 2 when left unset.

*Guess 2: moving `'timeout'` into `requestOptions:` is enough.* The SDK never enforces that option, so by itself it changes nothing. The limit, in seconds, belongs on the HTTP client that the SDK sends requests through:

```php
use Anthropic\Client;
use GuzzleHttp\Client as GuzzleClient;

$client = new Client(requestOptions: [
    'transporter' => new GuzzleClient(['timeout' => 5.0]),
    'maxRetries' => 2,
]);
```

*Guess 3: `withRawResponse()`.* No such method exists. The HTTP response comes from `->raw`, whose methods take a single array of camelCase keys in place of named arguments. Calling `parse()` on the response produces the normal result:

```php
$response = $client->messages->raw->create([
    'model' => 'claude-opus-5-6',
    'maxTokens' => 1024,
    'messages' => [['role' => 'user', 'content' => 'Hello']],
]);
$message = $response->parse();
```

*Guess 4: beta calls need a different technique for raw access.* They don't. `$client->beta->messages->raw` follows the same pattern, and `'betas'` is one more key in the array.

*Guess 5: `foreach ($client->models->list() as $model)` walks the models.* A list call hands back a page, and looping over a page yields further pages. To visit every item, loop over `$client->models->list()->pagingEachItem()`. When only the current page matters, call `getItems()` on it.